**Is there a short Anthropic course on handing tasks off to helpers in Claude Code? How long is it, and do I get a badge at the end?**

Claude Academy offers "Introduction to subagents," a course about delegating tasks to Claude Code subagents, which are isolated assistants that work in their own context windows and return focused summaries. It has 4 lessons and runs 45 minutes. There is no completion badge for this course. You can find it at https://academy.claude.com/courses/introduction-to-subagents.